**Decision guide: which secret goes where in Claude Managed Agents (Go SDK)**

Three objects are involved when a Claude Managed Agents session works with GitHub from Go. The agent is the persistent configuration that names a model, tools and MCP servers. A vault is a store of credentials for MCP servers. A session resource is something mounted into one session, such as a repository. All three are reached through the Go SDK's `client.Beta` namespace.

| What you have | Where it belongs |
|---|---|
| An MCP server's name and URL | The agent's `MCPServers` field, with no auth |
| The credential for that MCP server URL | A vault, attached through the session's `VaultIDs` |
| The GitHub token for a mounted repository | `AuthorizationToken` on the repository resource |

Choose a vault when the secret is for an MCP server, and that includes the GitHub MCP server. Choose the resource field when the secret is the token for a repository that you mount. A single session can use both:

```go
session, err := client.Beta.Sessions.New(ctx, anthropic.BetaSessionNewParams{
    Agent:         anthropic.BetaSessionNewParamsAgentUnion{OfString: anthropic.String(agent.ID)},
    EnvironmentID: environment.ID,
    VaultIDs:      []string{vault.ID},
    AsyncTools: anthropic.BetaManagedAgentsSessionAsyncToolsParamsUnion{
        OfEnabled: &anthropic.BetaManagedAgentsSessionAsyncToolsEnabledParams{},
    },
    Resources: []anthropic.BetaSessionNewParamsResourceUnion{
        {
            OfGitHubRepository: &anthropic.BetaManagedAgentsGitHubRepositoryResourceParams{
                URL:                "https://github.com/org/repo",
                MountPath:          anthropic.String("/workspace/repo"),
                AuthorizationToken: "ghp_your_github_token",
            },
        },
    },
})
```

Here `vault.ID` supplies the GitHub MCP credential, and the `OfGitHubRepository` entry mounts the repository at `/workspace/repo` with its own token. The agent and the environment must already exist, so the call refers to them by ID. `VaultIDs` is a slice because a session can attach more than one vault.